An engineering director prepares a weekly usage summary by hand. Before dropping the chore, she wants to know whether the built-in usage reports are already being opened in her organization.

Views of those reports are logged in the compliance activity feed of the Claude Compliance API. The activity type `platform_usage_report_claude_code_viewed` records that the Claude Code usage report was viewed, and `platform_usage_report_messages_viewed` records that the messages usage report was viewed. Both values go in the `activity_types[]` query parameter:

```http
GET /v1/compliance/activities?activity_types[]=platform_usage_report_claude_code_viewed&activity_types[]=platform_usage_report_messages_viewed
```

Because the two reports have separate types, she can count the views of each one. Views of the cost report have their own type, `platform_cost_report_viewed`. For an accurate count she keeps paging until `has_more` is `false`, as a page can hold fewer than `limit` activities while more remain.